Claude Fable 5 (`claude-fable-5`), launched on June 9, 2026, carries a model-specific data retention requirement. Using the model requires 30-day data retention, and it is not available under zero data retention. The condition was announced at launch, alongside the model's other specifications such as its default 1M token context window and always-on adaptive thinking.